Enterprise Frontier Safeguards (EFS) for customer traffic is a beta offering that lets a company serving Claude keep its customers' safety data in a bucket held by the company or the customer. Every path begins with a one-time organization setup: accept the terms, connect a bucket, and create workspaces. After that, two answers decide the remaining steps. The first is whether end users can send open-ended prompts and get open-ended output. The second is who holds the key and bucket.